A count you log in a Claude-made water tracker widget on your iPhone won't sync to your iPad, and it isn't part of the iPhone's backups. It can, however, leave the device if the widget sends it to Claude, a connected app, or a site you allowed. The same holds for streaks, lists, and anything else you enter, because custom widgets in Claude for iOS (beta on Pro, Max, and Ultra) save entered data on the device where it was entered.